A quick way to learn whether a case brief format fits how a student really studies is to try it on the next assigned case. For that reason, the capability list shown after setup in Anthropic's law-student plugin recommends this as the opening task. The recommendation comes from the `cold-start-interview` skill in the claude-for-legal repository, and the command it names is:

```
/law-student:case-brief
```